**Q: I'm scripting a "who's paused" snapshot for our self-hosted Claude Managed Agents restore runbook. Is one call to the agents list, filtered to `paused`, enough?**

No. As an administrator, read every page of this request on your server, which includes archived agents:

```
GET /v1/agents?include_archived=true
```

Record each agent whose `status.type` is `pausing` as well as those that are `paused`. Take the snapshot after you have stopped workers, calling applications and whatever starts sandboxes. On Kubernetes, read the list a second time just before you stop the servers.

Your runbook also needs a branch for when no server is running. Start the new release's servers first, without sandboxes, and read the list from them. If those servers can't start, read the list after the restore, knowing that it lacks pauses made since the backup.